**Q: If the bash session is locked inside a VM, logging and secret filtering seem redundant. Nothing can escape, right?**

Output still leaves. With the Claude API bash tool, your application takes what a command prints and returns it to Claude in a `tool_result` block. If that text includes a credential, the credential goes along with it. Redact credentials and other secrets from the output before you return it.

Logging answers a different need: being able to audit what ran. Record every command together with its output. Both measures are recommended in addition to isolation in a container or virtual machine, alongside allowlist validation of commands and limits on the shell's CPU, memory and disk.